**After an organization is unlinked from the parent tree**

Unlinking an organization from its parent tree can put it out of a key's reach, just as deleting a role or group removes that record. Requests that still carry the old `org_uuid` are told that the organization "does not exist or the requester is not authorized to access it". A stale `role_id` or `group_id` gets only the generic `Role not found.` or `Group not found.` To learn what happened, look for the ID in the matching list endpoint and check recent Activity Feed entries. The Claude Compliance API reports all three cases as 404 `not_found_error`.